**Fast mode in Claude Code Remote sessions**

Fast mode became available in Claude Code Remote sessions with version 2.1.271 of Claude Code, Anthropic's agentic coding tool. The addition covers both cloud sessions and sessions on self-hosted runners. Two things can apply it: the fast-mode setting of the host, or the `/fast` command typed inside the session. Either one takes effect only where the user's organization allows it.